**Routing workflows: scalability and cost efficiency**

A routing workflow categorizes user input, usually with Claude as the router, and forwards it to exactly one specialized pipeline. The design is scalable: adding a new category is easy and does not affect the existing ones. It is also cost-efficient, because the application runs only the processing that a request actually needs. A video topic classified as Comedy, for example, goes through the Comedy pipeline alone, and the other genres' pipelines are not run for it.